**How often does /loop run in Claude Code without an interval?**

*My PR is busy for a while and then silent for hours, so no single interval fits. If I leave the time out, is there some fixed default?*

There is no fixed default for a prompt without an interval. Claude chooses the timing dynamically instead of using a cron schedule:

```text
/loop check whether CI passed and address any review comments
```

After each iteration, Claude picks a delay between one minute and one hour based on what it observed. Waits are short while a build is finishing or a PR is active, and longer when nothing is pending, so your loop slows down once the PR goes quiet. The chosen delay and the reason for it are printed at the end of every iteration.